"No replacement was performed" opens both match errors of `str_replace`, the text-swapping command of the Claude API memory tool. Your application returns one of them, leaving the file unchanged, when the search text `old_str` does not identify exactly one place:

```text
No replacement was performed, old_str `{old_str}` did not appear verbatim in {path}.
No replacement was performed. Multiple occurrences of old_str `{old_str}` in lines: {line_numbers}. Please ensure it is unique
```

The first is the recommended string for zero verbatim matches. The second is for repeated matches and lists the lines where they occur.